An advertising agency's license dashboard subtracts active members from purchased seats and reports several places left in its Claude Enterprise organization. The figure is too high, and the developer notices that a batch of interns was invited last week and never responded.

Those unanswered invitations explain the gap. When a Claude Enterprise plan draws members from a finite pool of purchased seats, an invite in the `pending` state consumes a seat before anyone accepts. The dashboard needs to count pending invites too, which the Admin API lets it do through `GET /v1/organizations/invites`.

A seat returns to the pool in three ways: the invite is withdrawn, the invite expires, or the member is removed later. To free the interns' seats without waiting for expiry, the developer withdraws each pending invite with `DELETE /v1/organizations/invites/{invite_id}`, using an Enterprise Admin API key with the `write:members` scope.